**External plugin sources (github, url, git-subdir)**

An external source is a `github`, `url` or `git-subdir` source in `marketplace.json` that points outside the connected repository. Organization marketplace sync (Claude Team and Enterprise plans) fetches a private one in only three cases:

- A github.com repository with the marketplace repository's owner.
- A repository on the organization's GitHub Enterprise host with its GitHub Enterprise App installed.
- A `url` or `git-subdir` source on the marketplace repository's GitLab host (on gitlab.com, also under the same top-level group or user namespace).

For a marketplace on a personal GitHub account added on or after December 10, 2026, a private github.com source must also be in the marketplace repository itself.